The developer supporting a small newsroom wants an agent that can look things up online, open the pages it finds, and leave its draft in a file that a checker can later inspect.

In Claude Managed Agents (beta), those abilities come from the agent toolset. The Claude Cookbook Outcomes guide (May 3, 2026) passed this Python value to `client.beta.agents.create` for its writer agent:

```python
tools=[
    {
        "type": "agent_toolset_20260401",
        "configs": [
            {"name": "web_search"},
            {"name": "web_fetch"},
            {"name": "read"},
            {"name": "write"},
        ],
    }
]
```

The writer's system prompt told it to save the deliverable to `/mnt/session/outputs/brief.md`. The tool choice matters twice under Outcomes, the feature that adds a grader agent: the grader receives the same model and tools as the writer, so these four tools are also what it has for inspecting the brief and fetching cited pages.